"What request shape will your agents send us?" the platform team at a museum ticketing company asks. They maintain the proxy that all model traffic passes through, and it was built to accept Amazon Bedrock-style invoke requests. The developer of the visitor-help agent needs the self-hosted Claude Managed Agents server to speak that shape.

The setting for this is `inference.gateway.format`, also available as the environment variable `CMA_INFERENCE__GATEWAY__FORMAT`. It names the request format that the model gateway (the proxy receiving model calls) accepts. There are three values: `bedrock-invoke`, `anthropic-messages`, and `vertex-raw-predict`. The setting has no default and is required whenever `inference.provider` is `gateway`; with any other provider, it doesn't apply.

For this proxy, the value is `bedrock-invoke`:

```yaml
inference:
  provider: gateway
  gateway:
    format: bedrock-invoke
```

The `gateway` provider also needs `inference.gateway.url`, `inference.gateway.model_map`, and `inference.credentials.supplier`.